# Troubleshooting connections to Claude Models on Google Cloud (Anthropic managed)

**The `ant` CLI isn't using the Google Cloud offering.**
The CLI selects Claude Models on Google Cloud (Anthropic managed) when the project, the workspace ID or the location is set. Google's general `GOOGLE_CLOUD_PROJECT` variable doesn't count, the base URL doesn't count, and the two together don't either. Pass `--google-cloud-project`, `--google-cloud-workspace-id` or `--google-cloud-location`. A fourth flag, `--google-cloud-base-url`, sets the base URL only. Use the latest CLI version as well, since a version without support ignores the `ANTHROPIC_GOOGLE_CLOUD_*` variables.

**The SDK client raises an error and no workspace ID is configured.**
The SDK client (in beta) reads the ID from `ANTHROPIC_GOOGLE_CLOUD_WORKSPACE_ID`. When a route needs a workspace and the ID is missing, the client raises an error unless the base URL is set. Export the ID, which starts with `wrkspc_`. If `ANTHROPIC_GOOGLE_CLOUD_BASE_URL` is unset, the client derives the base URL from the project, location and workspace ID.

**It's unclear which URL an organization route uses.**
Routes under `/v1/organizations/`, `/v1/user_profiles` and `/v1/compliance/` don't need a workspace ID, and their base URL leaves the workspace out:

```text
https://claude.googleapis.com/v1/projects/{project}/locations/global/claudeOrganization/invoke
```

Raw HTTP callers append the route's path to this URL. The latest SDK client chooses between this URL and the workspace-scoped one request by request, when you leave the base URL unset.

**A raw HTTP script reuses a saved token.**
The `Authorization: Bearer` header takes an access token from Application Default Credentials, and these tokens are short-lived. Generate a fresh one when the script needs it. On a machine with the gcloud CLI, run:

```bash
gcloud auth application-default print-access-token
```